**Worked example: one refactor using features from Claude Code 2.1.154 and 2.1.157**

Priya is reorganizing a large web project. Each step uses a feature released on May 28, 2026 (2.1.154) or May 29, 2026 (2.1.157).

She starts with the test suite, which should run while she works. Version 2.1.154 made a shell command runnable as a background session that can be attached to and detached from:

```bash
claude --bg --exec 'npm test'
```

Typing `! npm test` inside `claude agents` would have done the same.

The refactor is too big for one conversation, so she asks Claude to create a workflow. Dynamic workflows, introduced in 2.1.154, let Claude orchestrate work across tens to hundreds of agents in the background, and she views the run with `/workflows`.

Her changes sit in two Claude-managed git worktrees. She stays in one session, because 2.1.157 allowed `EnterWorktree` to switch between Claude-managed worktrees mid-session.

To check a page with Claude in Chrome, she has two browsers connected. She opens `/chrome` → "Select browser…", a choice added in 2.1.154. The choice was also offered in the chat when a browser action ran with multiple browsers connected.

Before committing she runs `/simplify`. As changed in 2.1.154, it performed a cleanup-only review of reuse, simplification, efficiency, and altitude, and applied the fixes. For bug hunting she runs `/code-review --fix` separately.

Finally she clears the worktrees with `git worktree remove`. Version 2.1.157 left Claude-managed worktrees unlocked once the agent finished, which let `remove` and `prune` clean them up.